A developer-productivity analyst wanted to know how much of his company's Claude Code plugin loading came from plugins the company had switched on centrally versus ones people added on their own. His telemetry export labeled nearly all of them `third-party`, so he assumed the question was unanswerable.

The answer sits in another field. In Claude Code's OpenTelemetry plugin loaded event, `plugin.name` and `marketplace.name` read `third-party` for community and third-party tier plugins unless `OTEL_LOG_TOOL_DETAILS=1` is set, but `plugin.scope` still reports where the plugin came from. A plugin that the organization's managed settings enable has the scope `org`, and `user-local` marks any other third-party plugin. These two are examples; the attribute has further values. Grouping the loaded events by `plugin.scope` gives the analyst his split even while the names remain masked.